A new teammate asks for the value that tells Claude Models on Google Cloud (Anthropic managed) which workspace to use, but they can't get into the Claude Console. Anyone who is able to open the Claude Console can find the value under **Settings > Workspaces** and pass it along. The teammate can recognize it by its first characters, `wrkspc_`, the prefix of a workspace ID.